**Q: Lost the whole `data/` directory on our Docker Compose MCP tunnel (Claude Enterprise). We have a current backup. Copy it back and done?**

Copying it back is only the first of three steps:

1. Restore `data/` from the backup, and give it the same owner and mode that it had before.
2. Update the server certificate. The certificate in the backup can be expired, so bring it up to date. How you do that depends on whether you supply your own server certificate, and otherwise on whether this is the first host or an added host.
3. Create both containers again.

This route applies when all of `data/` was lost and the backup is current. Without a current backup, the directory has to be rebuilt through a different procedure.